Hands-free mode, the default listening style of Claude's voice mode (beta), is designed to handle natural pauses without cutting the speaker off. A user can therefore speak at their own pace without rushing. Interruptions can still happen, and the fix is simple: start speaking again, and Claude will stop and listen. This mode performs best in quiet environments.